The session events endpoint, `https://api.anthropic.com/v1/sessions/$SESSION_ID/events`, is where an interrupt is sent in Claude Managed Agents (beta). Posting a `user.interrupt` event there interrupts the running session:

```bash
curl -X POST https://api.anthropic.com/v1/sessions/$SESSION_ID/events \
  -H "Content-Type: application/json" \
  -H "x-api-key: $ANTHROPIC_API_KEY" \
  -H "anthropic-version: 2026-10-21" \
  -H "anthropic-beta: managed-agents-2026-04-01" \
  -d '{"events": [{"type": "user.interrupt"}]}'
```

The event has a `type` and no other field. Deleting a session is a separate operation, performed with `DELETE /v1/sessions/$SESSION_ID`.